After agreeing on a set of checks for his lesson-plan skill, a teacher asks where those checks are recorded and what he will be looking at once the test runs finish.

Under the skill-creator skill in Anthropic's claude-plugins-official repository, drafted assertions (the pass/fail checks on a run's output) go in two places. Claude updates `evals/evals.json`, which holds the test cases, and also the `eval_metadata.json` file written for each test case. That file can start with an empty list, which is filled in at this point:

```json
{
  "eval_id": 0,
  "eval_name": "descriptive-name-here",
  "prompt": "The user's task prompt",
  "assertions": []
}
```

The skill also has Claude explain what the teacher will see in the results viewer: both the qualitative outputs of the runs and the quantitative benchmark.